**Keeping video subscriptions in step with a session on Windows**

Participants join, change their video status and leave during a video session, and a Windows application built on the Zoom Video SDK has to subscribe to and release their video canvases as that happens. The approach recommended by the Zoom plugin's `video-sdk/windows` skill (in anthropics/knowledge-work-plugins) is to react to SDK events. Five callbacks carry the work: `onSessionJoin`, `onUserJoin`, `onUserVideoStatusChanged`, `onUserLeave` and `onSessionLeave`. A C++ class receives them by inheriting from the delegate interface, as the skill's example class does:

```cpp
class MainFrame : public IZoomVideoSDKDelegate
```

The skill calls this the event-driven subscription pattern.